A support tool written in C# may want to show its operator why a prompt got no answer from Claude. The Claude API marks such a response with the stop reason `"refusal"` and attaches a category and an explanation. Unless the developer has opted in to refusal fallbacks, where a different model serves the declined request, that response is the end of the request. In the Anthropic C# SDK the marker is `StopReason`, and the attached object is `StopDetails`, with its `Category` and `Explanation` properties.